One backend gateway at a restaurant-software vendor serves three products: menu descriptions, review replies and supplier emails. Each product has its own workspace on Claude Platform, a compartment for API usage within the organization. The gateway currently stores three secrets and swaps between them for each call.

Three secrets are needed because of key scope. A Developer API key is scoped either to one workspace or to the organization, and a workspace-scoped key can access only the resources within that workspace.

For a shared gateway, an organization-scoped key is the alternative. The gateway holds one key and sends a workspace ID header on each Claude API request, carrying the `wrkspc_` ID of the workspace it wants. Whether a member can create such a key depends on their organization role. A service that handles only review replies can keep a workspace-scoped key.